For his annual review, Arjun keeps a private spreadsheet of everything he has done for the Model Context Protocol (MCP) project. His manager asks whether the project itself shows contributors' names anywhere public.

SEP-2148, MCP Contributor Ladder (created 2026-01-15, status Final), lists five ways the community recognizes contributors. There are contributor lists such as `MAINTAINERS.md`, and GitHub teams that provide appropriate access. There is public acknowledgment in release notes, and there are speaking opportunities at community events. The fifth is badges on community platforms, which apply only if implemented, so Arjun should not count on having one. He can check the contributor lists and release notes for his name and show his manager whatever applies to him. Because SEP-2148 is Final, it is kept as a historical record and describes the design as it was accepted.